**New project: is there a flag to switch code execution on?**

*A tutorial I found adds `code-execution-2025-05-22` to its requests. What's the equivalent value for `code_execution_20260521`?*

There isn't one. `code-execution-2025-05-22` was the beta header for the legacy Python-only tool type, `code_execution_20250522`, so the tutorial is written for that older version. The current versions of Claude's code execution tool, meaning `code_execution_20250825` or later, require no beta header. Listing the tool in the request is enough, as in this Python SDK call:

```python
client = anthropic.Anthropic()

response = client.messages.create(
    model="claude-opus-5-6",
    max_tokens=4096,
    messages=[{"role": "user", "content": "Compute the first 20 prime numbers"}],
    tools=[{"type": "code_execution_20260521", "name": "code_execution"}],
)
```

If you borrow more from that tutorial, note that its response handling probably targets the legacy block types as well.